Just before the course quiz in Claude Academy's "AI Fluency for creative work", the final lesson in the outline is titled "Putting it all together", and the quiz page lists it as the previous lesson. One step earlier is a lesson named "AI roles as Delegation outcomes". Those two lessons share a heading in the course outline, which is also called "Putting it all together".